Withdrawing an invite in the Admin API works only while the Claude Enterprise invite is `pending`, meaning the recipient has not accepted it and it has not expired. Invites that read as `accepted` or `expired` cannot be withdrawn. Withdrawal is also the first half of any correction: to change the email address or role on a pending invitation, withdraw it and then create a new invite with the right values.